**Two things an unpause can cost you**

Files can disappear and a distrusted container can get its access back in the period after a pause is lifted. On a self-hosted Claude Managed Agents server, a session that has gone past its idle limit may lose `/workspace` shortly after you unpause, and a sandbox left running may again reach Git and the gateway. Both are handled while the agent is still paused: reset the idle time for the overdue sessions, and stop each suspect sandbox.